**Holding more than one gift for Claude**

Suppose two friends each buy you a paid Claude plan as a present. You might expect to claim both in one go or pile one on top of the other, but neither is available. Stacking redemptions and redeeming several gifts at the same time are both ruled out for Claude gift subscriptions. Keep in mind that a gift's expiration falls 365 days after it was purchased.